To assess how ad creatives perform, Automations.app's Ads Reporting & Optimization plugin in the Claude marketplace has Claude compare variants with comparable audiences, objectives, bidding, placements, dates and traffic. This guidance applies when creative performance is the primary task. Among the plugin's 18 read-only skills, the one that carries it is `ads-creative-review`.